**How to cache tool definitions for a computer use or browser use agent (Claude API)**

An agent built on the Claude API's computer use or browser use tool resends its tool definitions on every turn, so caching them is worthwhile. The marker that sets a cache breakpoint looks like this:

```json
"cache_control": { "type": "ephemeral" }
```

1. **Attach the marker to the toolset entry.** Computer use and browser use are each declared as a toolset, a single entry in `tools` that contains several member tools. Put `cache_control` on that entry, and the breakpoint lands after the toolset's definition.

2. **Leave it out of member configuration.** The API does not accept `cache_control` inside a member's `configs` entry, because the members of a toolset load together as one definition.

3. **Account for screenshots.** With computer use, the presence or absence of screenshots in the conversation affects the messages cache. Browser use works the same way. This matches the general rule that toggling images between present and absent invalidates the messages cache.

4. **Know what a screenshot change leaves alone.** The cache is ordered `tools`, then `system`, then `messages`, and a change invalidates its own level and the levels that follow. Screenshot presence acts on the messages level, which is last, so the cached toolset definition sits ahead of it.

5. **Budget any further breakpoints.** A request can carry four. In a batch action, several markers on member `tool_use` or `tool_result` blocks collapse into one breakpoint at the end of the batch, yet each marker counts toward the limit. Use at most one per turn.